A bench scientist in a cell biology lab has never used an AI tool. Her free time comes in short gaps while incubations run, and she doubts that she could sit through long lectures. She wants training aimed at people who do her kind of work.

"AI Fluency for Scientists (beta)", a Claude Academy course, fits her situation. It is intended for working scientists in the life sciences, whether bench, computational or clinical, and no AI experience is needed. The course has 40 lessons and totals 3 hours. A single lesson takes 2 to 7 minutes, so one or two can fit into a waiting period, and most lessons are hands-on exercises in Claude.

Two limits are worth knowing before she starts: the course is in beta, and it awards no completion badge.